A literary agent wants headings with some character in her rights-fair deck, yet her dense synopsis text must not run past its boxes.

Anthropic's pptx skill for Claude, found in the anthropics/skills GitHub repository, keeps a list of safe fonts for this. Safe means two things: the font renders true-to-width in the skill's visual QA, a preview check made with LibreOffice, and it ships with Office. The list is Arial, Calibri, Cambria, Times New Roman, Courier New, Bookman Old Style and Century Schoolbook, to be used for body text and anything where fit matters.

For headers with personality at zero QA risk, the skill pairs a safe serif header (Cambria, Bookman Old Style or Century Schoolbook) with a safe sans body (Calibri or Arial). The pairing gives visual contrast while overflow checks stay reliable.